**I'm switching our Slack × Claude Managed Agents app to the claude-quickstarts code. I assume the webhook I registered with Anthropic can stay pointed at `/cma-webhook`?**

It can't. In the `anthropics/claude-quickstarts` version of the Slack × Claude Managed Agents app, the Anthropic webhook route changed:

```
old (claude-cookbooks):   /cma-webhook
new (claude-quickstarts): /managed-agents/webhook
```

Anyone who set up the old version from `anthropics/claude-cookbooks` needs to update the endpoint URL, and the place to do that is Claude Console → Manage → Webhooks. The route is one of three things that changed in the move. The other two are the way the agent and environment get defined and created, and the configuration file, which is now `.env` instead of `.env.local`.